**Seeing new plugin versions and where they came from**

An organization that wants to see newly created versions of its Claude plugins, and how each one arose, can find them in the Compliance API feed at `GET /v1/compliance/activities`. The record states the source of the version as `upload`, `marketplace_sync`, `library_publish` or `unspecified` in its `origin` field. Whether the version brought the plugin itself into being is shown by `is_initial_version`. The IDs involved are in `marketplace_id`, `plugin_id` and `plugin_version_id`. The activity type holding these fields is `claude_plugin_version_created`.